Claude Mythos 5.2, Claude Mythos 5.1, and Claude Mythos 5 have the status "Limited availability" on Anthropic's list of Covered Models, the Claude models designated for additional safeguards. Only approved partners can use them, under limited access programs. An organization that wants to ask about one of these Mythos models contacts its Anthropic account team.